# Troubleshooting Claude Approvals: approvals after a new push

Claude Approvals evaluates GitHub pull requests against `.claude/approvals.yml` and reports through the **Claude Approvals** check. These symptoms follow a push to an approved pull request.

**A teammate's approval no longer counts.** Compare the diff with the version that was approved. When the diff's text has changed, earlier approvals can stop counting. When the text is identical, an earlier approval can still count, provided GitHub hasn't dismissed it. A policy that should keep some approvals across changed diffs needs the `reuse` key.

**Claude's approval disappeared.** On evaluating the push, Approvals normally asks GitHub to dismiss Claude's own approval. Claude approves the new commit only if the check passes again.

**An old approval survived a push that edited `REVIEW.md`.** A policy that reuses approvals can keep counting one even after a push adds a change to a protected file, meaning a file that controls how pull requests are reviewed. Add this rule to the root policy file, leaving `reuse` out of this rule only:

```yaml
# in .claude/approvals.yml, under rules
  - purpose: "Earlier approvals stop counting when a push adds a change to these files."
    paths: ["**/.claude/**", "REVIEW.md", "**/CODEOWNERS", "**/.gitmodules", "**/.gitattributes"]
    nested: inherit
    verdict: { claude: comments, seats: 1 }
```

`nested: inherit` holds the rule in force beneath policy files in subdirectories.

**The rule was added but changed nothing.** It works only once the policy that contains it is enforced, so look for a remaining `mode: observe` line.

**The organization has a shared policy.** An organization policy is a policy file kept in one config repository for the whole GitHub organization. If one exists, the rule belongs there, with `nested: inherit` and patterns like `"org:*/REVIEW.md"`. Placed in a repository's file, it can replace a stricter organization rule.